`api.palmate.ai` is the address that the Palmate plugin for Claude connects to. The Claude marketplace listing gives this address under "What's included", beside the component that makes the connection. That component is a connector, and it is simply called Palmate, the same name as the plugin that lets users work with their Palmate chatbot projects and WhatsApp campaigns from Claude.